Finding the current value of a Claude organization setting calls for a direct lookup, because the Compliance API Activity Feed logs only edits that someone has saved, in activities such as `claude_organization_settings_updated`. If Anthropic alters a default, nothing appears in the feed. The endpoint that returns the present value is Get effective organization settings.